**Q: Filling in our model inventory sheet. For Claude Mythos 5.2 I need launch date, lifecycle state and how long it's guaranteed to stay around.**

Enter these three values:

| Field | Claude Mythos 5.2 |
| :--- | :--- |
| Released | November 9, 2026 |
| Status | Active (verification required) |
| Retirement | Not sooner than November 9, 2027 |

The retirement entry is a floor. Anthropic commits not to retire the model before November 9, 2027, one year after its release, so label that column "earliest retirement" and avoid recording it as a scheduled shutdown. Keep the parenthetical in the status as well: the model is active, but only organizations verified through Anthropic's verification programs can use it.